A wrapper script extends a Claude Code self-hosted runner, the process that executes cloud sessions on your infrastructure, with per-session setup that the runner can't do on its own. It fits four kinds of need:

- Provisioning short-lived credentials scoped to the session creator
- Exporting environment-specific secrets
- Preparing language toolchains
- Applying resource limits around the child process

Self-hosted environments, the feature that runners belong to, are in public beta on Team and Enterprise plans.